A consultant who serves crypto clients has downloaded the instructions file for an accounting-rule helper and needs to know where to put it so Claude Code will use it. The file is the SKILL.md of tres-erp-rule-suggestions, a skill in the TRES Finance plugin that guides users through creating ERP rules on Tres Finance. It is installed by copying SKILL.md into a Claude Code skills location, in a folder named `erp-rule-suggestions` created with `mkdir -p`.

There are two locations to choose from, project level or user level:

```bash
# Project-level
mkdir -p /path/to/project/.claude/skills/erp-rule-suggestions/
cp SKILL.md /path/to/project/.claude/skills/erp-rule-suggestions/

# Or user-level
mkdir -p ~/.claude/skills/erp-rule-suggestions/
cp SKILL.md ~/.claude/skills/erp-rule-suggestions/
```

The skill also needs a tres-finance MCP server configured and connected to the target organization.